`/claude-for-msft-365-install:update-user-attrs` writes per-user connection values for Claude for M365 as Microsoft Graph extension attributes. Run it after initial setup when LLM gateway, Amazon Bedrock, or Vertex AI settings differ between users, for example gateway URLs, regions, or AWS roles for separate teams. The add-in reads the values at sign-in, as claims in the user's ID token, provided the manifest contains:

```text
entra_sso=1
```

Extension attributes are readable directory data, so store only non-secret values in them.